**Which ID identifies the call that a tool result answers?**

It is the ID of the event in which the agent asked for the tool. In Claude Managed Agents (beta), that `agent.custom_tool_use` event also supplies the tool's name and input, so a Python client can build the whole reply from it. Below, `call_tool` stands for the code that runs the tool in your system:

```python
result_event = {
    "type": "user.custom_tool_result",
    "custom_tool_use_id": event.id,
    "content": [{"type": "text", "text": call_tool(event.name, event.input)}],
}
client.beta.sessions.events.send(session.id, events=[result_event])
```

The output travels as content blocks. The linking parameter is `custom_tool_use_id`, written `customToolUseId` in Java, `customToolUseID` in PHP, and `CustomToolUseID` in C# and Go.